**Chaining workflows with Claude: the basic idea**

A chaining workflow is a way of organizing an application's calls to Claude. It takes one large job and divides it into smaller subtasks that run one after another. The application does not pack the entire job into a single request and ask Claude to manage all of it together. It makes several requests, and each request covers a narrower piece of the work.

The shape of a chain is linear. An input enters the first processing task, and the work then passes to the second task, then to the third, until the last task yields the final output. Three tasks is only an illustration of the pattern. What defines a chain is that the tasks come in a fixed order.

That fixed order indicates which jobs suit the pattern. Chaining fits a large task whose pieces are non-parallelizable, meaning they cannot be run side by side at the same time. A script about a topic cannot be drafted until the topic has been chosen and researched, so selection, research and writing have to be carried out in sequence.

One of the main gains is focus. Because each request deals with a single aspect of the overall task, Claude can give its attention to that aspect alone. A request that asks only for research on a topic does not also have to handle choosing the topic or shaping a script, since neighboring steps in the chain own those jobs.